**Q: Managed Agents sessions stopped taking messages after an admin enabled EFS on our workspace. Bug?**

It's expected behavior. A Claude Platform workspace that has Enterprise Frontier Safeguards (EFS) turned on refuses some features, and new Claude Managed Agents sessions are one example. Sessions that were already there are affected as well: they stop accepting new messages once EFS is on. So you can neither start a fresh Managed Agents session in that workspace nor continue an old one. Anyone planning to enable EFS on an existing workspace should first check whether agent sessions run in it.